**Worked example: capturing HTTP details from a streamed Claude reply in C#**

A chat feature built on the Anthropic C# SDK streams its answers from Claude Opus 5.6. The team wants to see the HTTP status code and headers of each call while still consuming the stream item by item.

Step one is the `WithRawResponse` prefix. Placed in front of any HTTP method call on a client or a service, it returns an object that exposes the headers, the status code and the raw body.

```csharp
using System;
using Anthropic;
using Anthropic.Models.Messages;

AnthropicClient client = new();

MessageCreateParams parameters = new()
{
    MaxTokens = 1024,
    Messages = [new UserMessageParam { Content = "Suggest a name for a sailboat" }],
    Model = Model.ClaudeOpus5_6,
};

var response = await client.WithRawResponse.Messages.CreateStreaming(parameters);
var statusCode = response.StatusCode;
var headers = response.Headers;

await foreach (var item in response.Enumerate())
{
    Console.WriteLine(item);
}
```

Step two is the loop at the end. `Enumerate()` deserializes a streaming raw response into an `IAsyncEnumerable`, which `await foreach` walks through. Code that needs the underlying .NET `HttpResponseMessage` reads the `RawMessage` property.

A second screen in the same app makes a non-streaming call. Its raw response is converted with a different method, `Deserialize()`, which produces the typed `Message`:

```csharp
var response = await client.WithRawResponse.Messages.Create(parameters);
Message deserialized = await response.Deserialize();
```

`WithRawResponse` is written at each call where the details are wanted. For a record of every request that the SDK sends, the team can use OpenTelemetry tracing: once the application calls `AddSource("com.anthropic.sdk.csharp*")` to add the SDK's sources to its tracer provider, the SDK emits one span per request.